**Q: I closed a matter last year. Since it's archived, I can reuse its name for a new one in regulatory-legal, can't I?**

Not through the `new` subcommand. In the regulatory-legal plugin of claude-for-legal, the matter-workspace skill identifies each matter by a slug, a short name written in lowercase with hyphens, such as `acme-msa-2026`, `zenith-renewal` or `vendor-xyz-nda`. When `/regulatory-legal:matter-workspace new <slug>` runs, the skill tells Claude to check first that the slug is not already present at `matters/<slug>/` or `matters/_archived/<slug>/`. Archived matters are included in that check. If the slug turns up in either place, Claude is instructed to ask the user to pick a different one.